Keiko leads a small engineering team that has used Claude Code for months, mostly by typing one request at a time. She suspects the team is stuck at the surface and wants a conference talk that shows what more advanced use involves.

The Code with Claude session "Beyond the basics with Claude Code" fits her question. According to its description, the session covers "the mechanics that separate basic Claude Code use from real leverage." It names four of them: doing CLAUDE.md well, wiring tools in with MCP, packaging team knowledge as skills, and using auto mode safely.

Keiko can compare that list with her team's habits. Her wish to connect tools matches the MCP topic, and her wish to capture what her colleagues know matches the topic on skills. The session page is at https://claude.com/code-with-claude/session/tyo-beyond-the-basics-with-claude-code.